# Troubleshooting: reading Claude Approvals changes in the Compliance API feed

These entries cover the `claude_code_review_repository_updated` activity returned by `GET /v1/compliance/activities`. It records an update to a Claude Code Review repository configuration, identified by `config_id`, `repo_name` and `repo_owner`, and it reports Claude Approvals in `approvals_enabled` (after the change) and `previous_approvals_enabled` (before it).

**Symptom: `approvals_enabled` is `true`, yet Claude Approvals still seems off.**
Claude Approvals can be saved at three levels: the repository, its GitHub organization and the whole Claude organization. A `true` at one level doesn't override an off saved at another. Check the other two levels for a saved off.

**Symptom: `repo_name` is `"*"`.**
The asterisk is not a repository. In that case `approvals_enabled` describes the setting for all repositories of the GitHub organization.

**Symptom: `approvals_enabled` is missing.**
Two situations leave the field out. In the first, no value is saved; this is not an off, and a repository then follows its GitHub organization's value. In the second, Claude Approvals was off both before and after the change. Absence alone therefore can't be translated to on or off.

**Symptom: `previous_approvals_enabled` is missing.**
The same pair of causes applies to the earlier value: either nothing was saved before the change, so the repository followed its GitHub organization, or the setting was off on both sides of the change.

**Symptom: the update has no `status`.**
The optional `status` field holds `"active"` or `"disabled"`, the configuration's status after the change, and it is absent when the change did not set one. The `trigger_mode` field, which gives the updated trigger mode, is also optional on this activity.